**Before telling a customer they were turned down**

Don't report a decline on the basis of an empty Enterprise Frontier Safeguards (EFS) status, because emptiness neither confirms nor rules one out. Re-read the customer's user profile without `user-profiles-` betas, then confirm the eligibility mark with the `platform-efs-attestation-2026-11-05` beta. If the mark is there and the status remains `null`, your Anthropic account team is the next stop. For a marked profile, a decline normally appears in `programs.efs` as `rejected`.